**When I mention a library by its everyday name, how does the Context7 plugin in Claude Code work out which one to look up?**

The Context7 plugin, maintained by Upstash, has a tool for this called `resolve-library-id`. It searches for libraries and returns two things: Context7-compatible identifiers, also called library IDs, and the versions that are available. For Next.js, the identifier looks like this:

```
/vercel/next.js
```

Searching and identifying is this tool's job. Retrieving the documentation for a specific library is handled by the plugin's other tool, `query-docs`.